Listing forbidden programs and letting everything else through does not adequately protect a system that executes model-written shell commands. The approach to take is the reverse: specify which executables may run, and turn away any command containing `&&`, `|`, `;`, a backtick or `$()`, which are shell operators. This combination of an executable allowlist and operator rejection belongs in the application code that serves the Claude API's client-executed bash tool, `bash_20250124`.